# Reading a one-value `type` field after API version 2026-10-21

Some required fields in the Claude API can hold only one value. An agent message event in the Managed Agents beta, for example, always has the type `agent.message`. Earlier C#, Go, Java, PHP, and Ruby SDKs gave each such field its own enum type with a single member. The SDK versions that use API version `2026-10-21` make these fields constants and remove the enum types. The JSON sent and read is the same, so the work is in code that named the old enums. Optional fields keep their enums.

Code that inspects a response now compares against a literal, and each language has its own form.

Go SDK v2 uses the plain string:

```go
switch event.Type {
case "agent.message":
}
```

That case was previously `string(anthropic.BetaManagedAgentsAgentMessageEventTypeAgentMessage)`.

Java SDK v3 has no `type()` method on these classes. The `_type()` method returns a `com.anthropic.core.JsonValue`:

```java
if (message._type().equals(JsonValue.from("agent.message"))) {}
```

When the goal in Java is to tell a union's variants apart, the union's `is*()` and `as*()` methods and its visitor still do that job unchanged.

The PHP SDK compares with the string where code once used `Type::AGENT_MESSAGE->value`:

```php
$event->type === 'agent.message';
```

Ruby SDK v2 replaces the removed constant `Anthropic::Beta::Sessions::BetaManagedAgentsAgentMessageEvent::Type::AGENT_MESSAGE` with a symbol:

```ruby
event.type == :"agent.message"
```

The literal is therefore a string in Go and PHP, a string wrapped in `JsonValue.from` in Java, and a symbol in Ruby.